Elicitation error handling in the Model Context Protocol (MCP) 2026-07-28 specification sets two expectations for servers that request information from users through the client. Servers SHOULD NOT assume that an elicitation request will always succeed. Servers also MUST handle three cases: the user declines the elicitation, the user cancels it, or the client fails to process the request. A decline is an explicit refusal, while a cancel is a dismissal without an explicit choice. The response reports which action occurred:

```json
{
  "action": "decline"
}
```